**I want to feed Claude Opus 4.7 a big codebase plus UI screenshots and get back redesigned mockups with a long report. Does one normal API call cover that?**

Most of it. Claude Opus 4.7 accepts text and images as input, so source files and screenshots are both valid, and its context window is 1M tokens.

The output side has two limits. First, Claude Opus 4.7 returns text only, so it can describe a redesign in writing but won't hand back mockup images. Second, a synchronous Messages API request returns at most 128K output tokens, far less than the context window. Your report has to fit within that 128K cap. A higher cap of 300K tokens exists for this model only as a beta on the Message Batches API, with the `output-300k-2026-03-24` beta header.